Two settings must be enabled by an Enterprise owner before members can use Claude Cowork from a panel in their Chrome browser: Claude in Chrome, and Cowork in the cloud (sessions that run on Anthropic's infrastructure). Enabling only one of them is not enough. The feature in question is the Claude in Chrome side panel, which Pro, Max, Ultra, and Team plans also include.